**Changing the tool set while async calls are in flight**

An agent on the Claude Messages API may gain or lose custom tools while async calls are running. A tool added partway through can be called asynchronously, and withdrawing a tool leaves its call able to receive late results. The wait tool, which Claude calls to wait on async work, is stricter: a request with a running or late result gets a 400 error unless that tool is available after the final message. The blocks involved are `tool_addition` and `tool_removal`, part of mid-conversation tool changes, in beta.